`human_review` is the key in `inference_data_privacy` that sets Anthropic Human Review for a workspace in an Admin API update. Set it to type `enabled` in the request that detaches a customer-owned bucket in Enterprise Frontier Safeguards (EFS, in beta), because Anthropic can refuse a detach that leaves review off. In Python:

```python
client = anthropic.Anthropic()

workspace = client.beta.organization.workspaces.update(
    "wrkspc_01AbCdEfGhJkLmNpQrStUvWx",
    inference_data_privacy={
        "safeguards_storage": {"type": "internal"},
        "human_review": {"type": "enabled"},
    },
    betas=["efs-2026-10-01"],
)
```

If your organization's policy requires Anthropic Human Review to be off, change the policy before sending this.